`allowManagedHooksOnly` or `disableAllHooks`, when set to `true` in the Claude Code managed settings on each device (the computer that runs Claude Desktop), stops Claude Desktop from copying a plugin's `hooks` directory to any SSH host. The effect reaches beyond SSH remote sessions: plugins' hooks and users' hooks also stop in sessions in the Claude tab and in local Code sessions. With `allowManagedHooksOnly`, plugins that the managed settings themselves turn on are exempt.